Building an AI-assisted customer support system that can draw on a knowledge base is the goal behind one of Anthropic's starter projects for the Claude API. It relies on Claude's ability to understand and to generate natural language. Within Claude Quickstarts, the collection hosted in the anthropics/claude-quickstarts repository on GitHub, this project is listed as the Customer Support Agent.